`Channel only` is a value of Claude Tag's `How should Claude work in channels with guests` setting, and it takes effect only on scopes whose `Claude Tag version` is `New`. It lets Claude Tag answer where Slack guests are present, using the channel's own instructions and connections plus any access bundle attached directly to the channel. Nothing is inherited from the workspace or organization, memory and skills are unavailable, and the standard environment replaces the scope's own. Treat the channel's items as in use while guests are present, and check its bundles before opening it to guests.